**A follow-up that needs no recap**

An agent in Claude Managed Agents (beta) can message a subagent it called earlier and count on it having retained all of its previous turns, because a subagent's thread persists. Such threads appear at runtime as work is delegated, and workflow runs add threads too. The delegating agent's own activity shows up elsewhere, on the session-level event stream. That stream is known as the primary thread.